**Coming from languages with keyword arguments, all these `option.With...` calls in Anthropic's Go SDK look odd to me. What pattern is this?**

It's the functional options pattern. Each function in `github.com/anthropics/anthropic-sdk-go/v2/option` returns a `RequestOption`: a closure whose job is to mutate a `RequestConfig`. You collect the closures you want and pass them in at one of two places, either `anthropic.NewClient(...)` or the end of an individual request's argument list.

```go
client := anthropic.NewClient(
	option.WithAPIKey("my-anthropic-api-key"),
)

message, err := client.Messages.New(ctx, params,
	option.WithRequestTimeout(20*time.Second),
)
```

Here `ctx` is a context and `params` is an `anthropic.MessageNewParams`. The API key option is supplied to the client, and the timeout option is supplied to that one call.